**Q: My Managed Agents replies show up all at once instead of appearing token by token, and there's no error anywhere. What did I break?**

Possibly nothing. Token previews in Claude Managed Agents come from `event_deltas` streaming, which is part of the 2026-07-01 Managed Agents update and rolls out per organization. If your organization does not have access, the parameter is silently ignored: no `event_start` arrives, and each reply lands whole. The setup guide for the assistant-ui quickstart in anthropics/claude-quickstarts says this is not a bug, and the quickstart handles both cases with the same code path. The guide advises confirming which behavior your organization has before "fixing" streaming. Whether `event_start` arrives is the sign to look for.